**Q: How do I tell whether an MCP extension is experimental, beta or stable? Is there a status field?**

Check the path. SEP-3392 (created 2026-09-25) says that in a Model Context Protocol `ext-<area>` repository, each extension's specification MUST be at `specification/<stage>/<name>`. The `<stage>` part is `experimental`, `beta` or `stable`, and `<name>` can be a file or a directory. With illustrative extension names:

```
ext-tasks/
  specification/
    experimental/
      partial-results.md
    beta/
      steering.md
    stable/
      tasks/
        2026-07-28/
        draft/
    archived/
```

Here `steering.md` is Beta and `tasks` is Stable. The stage directory MUST match the extension's real stage, and no other marker is required. An extension MUST NOT appear under more than one stage directory.